**One folder too deep**

Samir is a computer science student building a study helper with the Claude Agent SDK. He only cares about the skills in the add-on that he downloaded, so he pointed his configuration straight at the subfolder that holds them, `./my-plugin/skills`. A classmate reading his code tells him that the path looks wrong.

The classmate is right. The add-on is a plugin, a package that extends Claude Code, and the path given in the Agent SDK's `plugins` option should point to the plugin's root directory. The root is the parent of `skills/`, `agents/`, `hooks/`, `commands/`, or `.claude-plugin/`. Samir finds the folder that contains `skills/` and uses that one. With the Python Agent SDK, the corrected configuration drops the last path segment:

```python
from claude_agent_sdk import ClaudeAgentOptions

options = ClaudeAgentOptions(
    plugins=[{"type": "local", "path": "./my-plugin"}]
)
```